**Worked example: two projects after the Claude Security move**

Consider a Claude Enterprise organization with two projects that moved automatically from the earlier version of Claude Security to the latest one. The behavior below follows the Claude changelog entry of November 23, 2026. At that date the latest version was in public beta, and it scans repositories as code changes.

*Project A had a schedule on.* Its findings appear in the latest version, each with the status it had before. The scan history is not there, and the schedule itself was not copied either. Because the schedule had been on, the project normally starts continuous monitoring by itself. That monitoring is charged at token cost, even though nobody clicked anything to start it.

*Project B arrives paused.* Its findings and their statuses are also present, again without scan history. The project's owner can click "Resume scans", which turns on continuous monitoring. The charge is again at token cost.

*What the two share.* Whether continuous monitoring starts by itself or through the owner's click, it is billed on the same basis. Neither project brings a schedule from the earlier version. Both projects, and the findings moved with them, have new IDs in the API, so a script that looks up Project A or one of Project B's findings by an old ID needs the new value.